The Node.js WebSocket example in the Zoom plugin's guide "Retrieve Meeting Details and Subscribe to Events" depends on two packages, `axios` and `ws`. It reads four environment variables: `ZOOM_CLIENT_ID`, `ZOOM_CLIENT_SECRET`, `ZOOM_ACCOUNT_ID` and `ZOOM_WEBSOCKET_SUBSCRIPTION_ID`. The first three go into the OAuth token request, and the fourth goes into the WebSocket connection URL.

```javascript
const axios = require('axios');
const WebSocket = require('ws');
```